**Q: My research agent starts a report through an MCP tool, checks once, says it's "waiting", and then just stops until I type something. Has anyone else seen this?**

This behavior was reported in SEP-1686, the Model Context Protocol Tasks proposal created 2025-10-20, which did not name the model. A deep research tool had been split into `create`, which starts a report job, and `get`, which fetches its status or result. The agent sometimes called `get` once, ended its turn claiming to be "waiting", and could not resume until a new user message arrived.

Expiration times became harder to set too, because nobody could predict when the client would retrieve the result. SEP-1686 is a historical record of the experimental tasks feature in the `2025-11-25` specification.